From 7 up to 18: that is the range in how many Claude models a cloud platform lists for choosing between thorough and token-efficient Messages API responses. Microsoft Foundry (hosted on Azure) is lowest at 7. Next come Amazon Bedrock at 11, Claude Platform on AWS at 15 and Amazon Bedrock (bedrock-runtime) at 17. Microsoft Foundry (hosted on Anthropic) and both Claude Models on Google Cloud offerings reach 18. Each figure counts models listed for the effort parameter.